**Q: My Windows app joins a Zoom meeting through the Meeting SDK and asks the host for permission to record locally. How do I find out what the host said?**

The answer is delivered to your recording event listener. After you call `RequestLocalRecordingPrivilege()` on the `IMeetingRecordingController`, the result arrives in `onLocalRecordingPrivilegeRequestStatus(RequestLocalRecordingStatus status)`, a callback of `IMeetingRecordingCtrlEvent`. The local recording example in the Zoom plugin for Claude handles three values by name:

- `LocalRecordingRequestStatus_Granted`
- `LocalRecordingRequestStatus_Denied`
- `LocalRecordingRequestStatus_Timeout`

A request can therefore end in a timeout as well as in an approval or a refusal. The example prints a message for each of the three and uses a `default` branch to print any other status it receives.